Giving the reason, not only the request, is a prompting pattern for Claude Fable 5. The model tends to perform better when the prompt states the intent, since context lets it link the task to relevant information instead of inferring the purpose by itself. The pattern matters especially for long-running agents that draw on multiple workstreams. A template:

```text
I'm working on [the larger task] for [who it's for]. They need [what the output enables]. With that in mind: [request].
```